Two students share a class project, a small Ruby program that gives Claude for Desktop weather lookups. Mei works on a Mac and Darnell on Windows, and they want the same starting layout on both machines.

They are building a Model Context Protocol (MCP) server with the Ruby MCP SDK, which ships as the `mcp` gem. On macOS or Linux, Mei runs:

```bash
mkdir weather
cd weather
bundle init
bundle add mcp
touch weather.rb
```

The first two commands create and enter the project directory. `bundle init` creates a Gemfile, `bundle add mcp` adds the SDK as a dependency, and the last line creates the server file. Darnell's PowerShell steps differ only in that last command:

```powershell
mkdir weather
cd weather
bundle init
bundle add mcp
new-item weather.rb
```

Both need Ruby 3.4 or higher and SDK 1.6.0 or higher.